An organization that wants to switch off Claude's live web lookups, or confine them to certain domains, needs an administrator to make the change. The controls are in the Claude Console's capabilities settings (platform.claude.com/settings/capabilities). No opt-in step is required in the other direction: unless an administrator has disabled it there, the feature is already enabled. The feature these settings govern is the web search tool, named `web_search` in Claude API requests.